Managers using an expense app complain that they get asked twice about the same reimbursement whenever the app's server drops and regains its connection to the Claude agent. The developer's code prompts for approval on every call that is marked as needing one.

The cause lies in how Claude Managed Agents reports custom tool calls, the calls that your application executes. A call that was already approved still shows `ask` after a reconnect, so its `evaluated_permission` alone cannot tell the client whether the manager has answered.

On reconnecting to a paused session, check the session's events for your own `user.tool_confirmation` for that call. In `events.list()`, count it only if it has a `processed_at`. If the confirmation is there, send only the call's `user.custom_tool_result`, without a second confirmation. Skip the call if its thread has terminated or it shows a result that you didn't send.